**commerce-prompt-caching on per-request data**

The commerce-prompt-caching skill, part of Anthropic's commerce-builder plugin, warns that putting anything per request into the static system block or the tool list breaks a prompt cache hit. Its examples are a name, a cart count, a page, a clock and a request id. The first four go in the context message, a system-role message rendered once per turn by `build_dynamic_context(...)`, wrapped by `context_message(...)` and appended after the user's message. A request id, the skill says, belongs nowhere in the prompt.